**Seeing what users typed into Cowork**

An OpenTelemetry collector can show that a prompt was submitted to Claude Cowork while revealing none of its wording. Cowork's monitoring on Team and Enterprise plans records each prompt either way, and the words are the optional part. The full text is exported only when user prompts are included in content capture, the option that organizations control through the `otlpContentCapture` device policy.